**I was planning on stereo L16 PCM at 48kHz from Zoom RTMS. That should be fine, shouldn't it?**

No, that combination won't work, because Zoom RTMS supports stereo only with the Opus codec. This warning comes from the media-types reference in the RTMS skill of the Zoom plugin for Claude (anthropics/knowledge-work-plugins), which lists these audio options with their numeric codes:

- Sample rate: 8kHz (0), 16kHz (1), 32kHz (2) or 48kHz (3)
- Codec: L16/PCM (1), G.711 (2), G.722 (3) or Opus (4)
- Channels: mono (1) or stereo (2)
- Data option: mixed (1) or multi-stream (2)
- Send rate: 20ms is recommended

To get two channels, switch to Opus (4). If L16/PCM matters more to you, use mono (1).